`ant profile set`, the Claude Platform `ant` CLI command for editing a profile (a named, stored sign-in and its settings), has six writable keys: `workspace_id`, `base_url`, `organization_id`, `scope`, `client_id` and `console_url`. One of these goes in the key position, followed by the value to store and the `--profile` flag that names the profile:

```bash
ant profile set workspace_id wrkspc_01... --profile other-ws
```